**Letting Anthropic use one key, set up in the browser**

To let Anthropic use a Google Cloud KMS key as Claude's customer-managed encryption key (CMEK), two roles go to `anthropic-cmek-client-us@gcp-anthropic-cmek-clients.iam.gserviceaccount.com`, and that address is never taken from email or chat. The roles are Cloud KMS CryptoKey Encrypter/Decrypter and Cloud KMS Viewer, the second chosen through **Add another role**. The grant covers the key itself, so stop if **Resource** names the key ring or project. The address goes under **New principals**, and **Save** applies the grant. The dialog opens from **Grant access** in the **Permissions** panel, once the key's checkbox is selected on the key ring details page.